**Changing `tools` with `setMessagesParams()` (Anthropic TypeScript SDK)**

`BetaToolRunner.setMessagesParams()` updates the beta tool runner's conversation parameters, but three limits apply when the parameter is `tools`. The change misses the prompt cache. It does not undo anything done earlier by `addTools()` or `removeTools()`, the methods of the `inline-tools-2026-09-15` beta. It works only on a runner created with `thread: false`, the setting that sends the whole history with every request.

```ts
// runner created with thread: false
runner.setMessagesParams((prevParams) => ({
  ...prevParams,
  tools: [readFileTool, queryDatabaseTool],
}));
```